**How does my code know that Claude is waiting on a function?**

The response says so in two places. Its content lists the requested calls, each with an identifier unique to that call, the tool's name and the arguments, such as `"input": {"location": "San Francisco, CA"}` for a tool named `get_weather`. These entries are `tool_use` blocks with the fields `id`, `name` and `input`, and there can be more than one. The Claude Messages API also marks the whole response with a `stop_reason` of `tool_use`. In the Python SDK, with `response` returned by `client.messages.create`:

```python
for block in response.content:
    if block.type == "tool_use":
        print(block.id, block.name, block.input)
```